Filling gaps on an existing Trello board does not require opening the Trello app. A user planning a wedding, for instance, can ask Claude to review the tasks on the wedding planning board and add anything missing. The Claude marketplace lists this use as "Enrich your Trello content without having to open the app", among the things that can be done with the Trello connector on Claude.